# Worked Example: Investigating a Failed Build with the CircleCI Connector

Suppose a developer has added the CircleCI connector from the Claude marketplace and learns that a build has broken. The connector links Claude to the developer's CI/CD (continuous integration and delivery) pipelines on CircleCI. Its marketplace listing describes two ways to troubleshoot a failure: pulling the failure logs for a specific build, and digging into the test results for a job.

**Finding the failure.** The developer writes, "Which job failed in my latest run?" The connector's read-style tools for runs and workflows are `list_runs`, `get_run`, `list_run_workflows`, `get_workflow` and `list_workflow_jobs`, names that lead from runs down through workflows to jobs.

**Reading the logs.** Next comes, "Show me the logs for that build and explain the error." The listing says that Claude can pull a build's failure logs and help the user understand what went wrong. The job-level tools include `get_job` and `get_job_logs`.

**Narrowing to tests.** If the trouble is in the test suite, the developer asks, "Which tests failed, and why?" Claude can examine the job's test results to pinpoint the failing tests and their cause. The tool named for a job's tests is `list_job_tests`. Two more tools complete the job-level set: `get_job_resource_usage` and `list_job_artifacts`.

**Acting on a workflow.** The run and workflow group also holds two tools named for actions, `rerun_workflow` and `cancel_workflow`. A developer who has finished reading the logs could ask Claude to rerun the workflow or to cancel one.